# The Light-Theme Layer Palette in the Code-Map Template

Anthropic's Playground plugin, published in the GitHub repository anthropics/claude-plugins-official, builds playgrounds. A playground is a self-contained HTML file with interactive controls, a live preview and a prompt output that can be copied. One template of its playground skill, code-map.md, is meant for visualizing codebase architecture. Components are drawn as nodes, which are rounded rectangles on an SVG canvas, and each node belongs to a layer. For a light theme, the template defines a palette with a node fill color for each of six layers.

| Layer | Node fill | Covers |
|---|---|---|
| Client/UI | #dbeafe (blue-100) | React components, hooks, pages |
| Server/API | #fef3c7 (amber-100) | Express routes, middleware, handlers |
| SDK/Core | #f3e8ff (purple-100) | Core libraries, SDK wrappers |
| Agent/Logic | #dcfce7 (green-100) | Business logic, agents, processors |
| Data | #fce7f3 (pink-100) | Database, cache, storage |
| External | #fbcfe8 (pink-200) | Third-party services, APIs |

The first four layers each have their own hue. Blue marks the interface, amber marks the Express server side, purple marks core libraries and SDK wrappers, and green marks business logic, agents and processors. The last two layers share pink and differ by shade: Data takes pink-100, while External takes the darker pink-200.

Five of the six fills carry a -100 shade name, and External is the only one at -200. A node filled with #fef3c7 therefore reads as a route, middleware or handler, and one filled with #f3e8ff reads as a core library or SDK wrapper.